**Deletion protection in Claude Cowork**

Deletion protection is the Claude Cowork safeguard that covers the permanent removal of files. Before Claude permanently deletes any file during a Cowork task, it needs the user's explicit permission. A permission prompt appears, and the user has to select "Allow" on that prompt before Claude is permitted to carry out the deletion.